**Checks for a failing Zoom Meeting SDK Web signature**

A developer whose signature keeps failing verification can run Zoom's official auth-endpoint-sample (github.com/zoom/meetingsdk-auth-endpoint-sample) as a test. That is the last item on a short checklist from the Zoom plugin in Anthropic's knowledge-work-plugins repository. Before it come confirming the SDK Key and Secret in the Marketplace, inspecting the signature generation code, and keeping server time correct through NTP sync. The checklist targets one failure in the Zoom Meeting SDK for Web: "Signature is invalid", error code 3712.